**Picking between Opus, Sonnet and Haiku for a JSON extraction job. Does Claude's structured outputs feature narrow the choice?**

All three families have supported models, so check the specific version you want. Structured outputs is a stable feature that works with these model IDs:

- **Opus:** `claude-opus-5-6`, `claude-opus-5-5`, `claude-opus-5`, `claude-opus-4-8`, `claude-opus-4-7`, `claude-opus-4-6` and `claude-opus-4-5-20251101`
- **Sonnet:** `claude-sonnet-5-6`, `claude-sonnet-5-5`, `claude-sonnet-5` and `claude-sonnet-4-6`
- **Haiku:** `claude-haiku-5-5` and `claude-haiku-4-5-20251001`

Two of these IDs carry a date suffix, `claude-opus-4-5-20251101` and `claude-haiku-4-5-20251001`, while the rest do not. Several Fable and Mythos models support structured outputs as well.